For each call that a ski resort's snow-report writer makes to Claude, the operations team wants a log line with two items: an identifier for the request and the remaining request count. The C# developer isn't sure what names to look up.

Both are on the raw response, the HTTP response object that `WithRawResponse` returns in the Anthropic C# SDK. Rate limit headers follow the pattern `anthropic-ratelimit-*`, and `anthropic-ratelimit-requests-remaining` is one of them. The request id has its own property, `RequestID`, so it needs no header lookup.

```csharp
using System;
using Anthropic;
using Anthropic.Models.Messages;

AnthropicClient client = new();

using var response = await client.WithRawResponse.Messages.Create(new MessageCreateParams
{
    Model = "claude-opus-5-6",
    MaxTokens = 1024,
    Messages = [new UserMessageParam { Content = "Summarize: 20 cm fresh snow, all lifts open." }],
});

Console.WriteLine(response.RequestID);
if (response.TryGetHeaderValues("anthropic-ratelimit-requests-remaining", out var values))
{
    Console.WriteLine(string.Join(", ", values));
}
```